"We added the traffic splitter and the cost went up." The developer of a log-triage tool for on-call engineers had put a small predictor in front of two Claude models, meant to reserve the big one for difficult incidents. For the benchmark she used the set she trusted most: forty of the nastiest outages in the archive.

That choice explains the result. A difficulty router evaluated on a hard subset defeats itself. Every case in the subset is hard, so everything routes to the big model, and the routing overhead is paid for nothing.

A router saves money only on the full distribution of traffic, where some requests really do go to the cheaper model. She should rebuild the eval from the full traffic frame, routine alerts included, and treat any projected saving as paper-only until the predictor has been tested.